In a 3D printing shop's order system, one script measures a customer's model, estimates material and sends the job to a printer. The owner wants to approve each print without freezing the quoting work for other orders.

Claude Managed Agents with async tools (beta, header `managed-agents-2026-04-01`), in which the agent calls tools from scripts, behaves this way. A call that needs confirmation doesn't start until it is allowed, and only the code that needs its result has to wait. The agent, its other scripts and the same script's other calls can continue, although the server can delay a call.

One detail falls to the shop's developer. The printer tool is a custom tool, so the shop's own client must hold that call until the owner allows it, and only then start the printer.